**How should I word the report? Few preserved-thinking breaks, but honestly our production conversations contain almost no thinking.**

State it as low exposure, and do not mark the harness as passing. On Claude models with preserved thinking, such as Claude Haiku 5.5, a break occurs when a replayed `thinking` block no longer matches the conversation because an earlier part was edited. With little thinking in the traffic, the Claude API had little to check, so a low count describes the traffic and leaves the harness's history handling mostly untested. Say plainly that production carries little thinking. To test the harness itself, make a separate capture whose assistant turns do hold thinking, using tasks that need reasoning or a raised `output_config.effort`.